# Glossary: terms in an MCP connector request

The MCP connector is a beta feature of the Claude Messages API that reaches remote Model Context Protocol (MCP) servers without a separate MCP client. A request turns it on with one `mcp-client` beta header that the platform accepts.

**Server definition.** An entry in the `mcp_servers` array holding the connection details, including the server's `name`.

**MCPToolset.** An object placed in the `tools` array that decides which of a server's tools are enabled and how each is configured.

**`type` and `mcp_server_name`.** The toolset's two required strings. The first must be `mcp_toolset`. The second must equal a name defined in `mcp_servers`, and the API enforces that match. A toolset with nothing else exposes all of the server's tools, since `enabled` starts out `true`.

**`default_config`.** An optional object of settings for every tool in the set.

**`configs`.** An optional object that maps tool names to configuration objects. A name that the server doesn't offer is accepted, because a server's tools can change.

**Tool options.** The booleans `enabled` and `defer_loading`, which are valid at both levels:

```json
{
  "type": "mcp_toolset",
  "mcp_server_name": "example-mcp",
  "default_config": {"enabled": true, "defer_loading": false},
  "configs": {
    "specific_tool_name": {"enabled": true, "defer_loading": true}
  }
}
```

**`cache_control`.** An optional object that configures a prompt caching breakpoint for the toolset.

**`tools` (inside the toolset).** An optional array carrying a pinned copy of the server's tool list. It is a different field from the request-level `tools` array that contains the toolset. Pinning needs the `mcp-client-2026-09-15` or `mcp-client-2026-11-21` beta header; `mcp-client-2025-11-20` does not support it.